Renaming, tagging or deleting a session that cannot be found throws an error in the Claude Agent SDK for TypeScript, and from version 0.3.352 that error identifies its cause with a code. Whether the call was `renameSession()`, `tagSession()` or `deleteSession()`, the thrown error carries this property, which an app can check to separate a missing session from other failures:

```typescript
code: 'SESSION_NOT_FOUND'
```